`go install` builds the `ant` CLI, the command-line tool for the Claude API, from source. Go 1.26.11 or later is required for this method.

```bash
go install github.com/anthropics/anthropic-cli/v2/cmd/ant@latest
```

The resulting binary is written to `$(go env GOPATH)/bin`. If that directory is not already on `PATH`, it has to be added:

```bash
export PATH="$PATH:$(go env GOPATH)/bin"
```